At a small tutoring company, a developer has embedded video lessons in a desktop app. Startup looks clean, yet when a tutor clicks to enter the lesson, nothing connects.

This matches a case in the Zoom plugin's troubleshooting guide for the Zoom Meeting SDK on Electron, kept in Anthropic's knowledge-work-plugins repository: the SDK initializes but the join fails. A successful initialization leaves three things still to check. First, he should verify that the auth callback, which reports the result of authentication, succeeded before the join is attempted. Second, he should validate the format of the meeting number and the passcode. Third, if the tutor is starting the meeting rather than only joining it, he should confirm the role and the host-specific fields for that start flow.